A scientist's sequence design job fails at startup, complaining that a model file is missing and then trying to fetch it from the internet. The Binder Gauntlet cluster setup, in Anthropic's anthropics/life-sciences repository, expects every tool's weights to be baked into the container image at build time so that no job downloads anything. Its troubleshooting table gives two likely causes when a tool cannot find its weights or tries to download them. The weights path inside the image may differ from what `TOOLS.md`, the file recording how each tool is called, says. Or the tool may default to fetching. The fix is to correct `TOOLS.md` and point the tool's weights or cache variable at the baked-in path.